**How long should I wait for the HIPAA compliance card on Claude Platform on AWS before I ask someone, and who would that be?**

Allow a day or more. After your organization accepts its private offer for Claude Platform on AWS, the **HIPAA compliance** card, where HIPAA readiness is enabled, can take that long to appear in the Claude Console.

While you wait, check the other requirements: the organization has no Zero Data Retention (ZDR) arrangement, and you are signed in with the Admin role. If the card still doesn't appear, or if your organization doesn't meet the requirements, contact your Anthropic account representative or the Anthropic sales team at https://claude.com/contact-sales. Keep in mind that enabling HIPAA readiness is permanent.